Looking for a session ID or workspace ID at the root of a Claude Managed Agents webhook body turns up nothing. Those values are one level down, together with the organization ID and the kind of event. The root holds only general information: the literal `"type": "event"`, an `id` for the event and a `created_at` time, plus the nested object with the details. That nested object is `data`. With the Anthropic Python SDK, given `event` from `client.beta.webhooks.unwrap()`:

```python
event.id               # outer object
event.data.type        # inside data
event.data.session_id  # inside data
```